**A colleague told me Enterprise Frontier Safeguards means "bring your own key, storage optional." True?**

Your colleague has it reversed. For Enterprise Frontier Safeguards (EFS, in beta) on Claude Platform on AWS, your own bucket is mandatory and your own encryption key is the optional part. A workspace with no customer-managed key uses an Anthropic-managed key instead.

If you do want your own key, you select it under the workspace's **Encryption key** setting on the Claude Console's Data retention page. Two consequences come with that choice: the attachment is permanent, and a customer-managed key turns off some features. Read the limitations of customer-managed keys before you save, since you can't detach the key later.